**Filling a PDF only after the values check out, in an Agent Skill**

To fill a PDF form safely, an agent can first extract the fields into `form_fields.json`, which records each field's name, type and required status. It then writes `field_values.json`, pairing field names with intended values, and validates that file. A failed validation means revising `field_values.json` and validating again before the form is filled. The three commands in order:

```bash
python scripts/analyze_form.py input.pdf
python scripts/validate_fields.py form_fields.json field_values.json
python scripts/fill_form.py input.pdf field_values.json output.pdf
```

An Agent Skill organized like this is using the plan-validate-execute pattern.